Parentheses instead of a minus sign for negatives, and a dash wherever a value is zero: both conventions are handled by Excel number formats in the discounted cash flow (DCF) models that Claude is instructed to build. The format `$#,##0;($#,##0);-` is the example given for turning all zeros into "-", while `(#,##0)` covers negative figures. Both rules belong to the dcf-model skill in Anthropic's financial-services repository.